`POST /aiservices/scribe/jobs` submits a batch job to Zoom AI Services Scribe. The Zoom plugin's Scribe API reference in Anthropic's knowledge-work-plugins repository gives its shape as follows:

```
Required: input, output, config
Optional: reference_id, notifications.webhook_url, notifications.secret
Response: job_id, state, submitted_at
```

The three required names are top-level fields of the request. The operation ID for this call is `submitBatchAsr`, and its summary is "Submit Batch Scribe Job".